A DevOps contractor has AWS credentials in his shell: an access key id, a secret key and a session token. He wants to follow an agent session from the command line and keeps looking for a place to paste an Anthropic key.

The curl example for the Claude Managed Agents Stream Events endpoint (beta) on Claude Platform on AWS uses no bearer API key. It authenticates with SigV4, AWS's request signing:

```bash
curl https://aws-external-anthropic.$AWS_REGION.api.aws/v1/sessions/$SESSION_ID/events/stream \
    -H 'anthropic-version: 2026-10-21' \
    -H 'anthropic-beta: managed-agents-2026-04-01' \
    --aws-sigv4 "aws:amz:$AWS_REGION:aws-external-anthropic" \
    --user "$AWS_ACCESS_KEY_ID:$AWS_SECRET_ACCESS_KEY" \
    -H "x-amz-security-token: $AWS_SESSION_TOKEN" \
    -H "anthropic-workspace-id: $ANTHROPIC_AWS_WORKSPACE_ID"
```

Three lines carry the authentication. `--aws-sigv4` includes the region and `aws-external-anthropic`, `--user` joins the access key id and secret key with a colon, and the `x-amz-security-token` header holds the session token.